How does a client know it has read every record for a day from the Claude Code Analytics API? It keeps requesting until the response says nothing remains. After an initial call, optionally sized with `limit`, the client saves the records in `data` and checks `has_more`: `false` means finished, and `true` means sending the `next_page` cursor as `page`. A continuation call with Admin API credentials, where `$CURSOR` holds the `next_page` value:

```bash
curl "https://api.anthropic.com/v1/organizations/usage_report/claude_code?\
starting_at=2025-09-08&\
page=$CURSOR" \
  -H "anthropic-version: 2026-10-21" \
  -H "x-api-key: $ANTHROPIC_ADMIN_KEY"
```